**Is it safe to clean up preview state only when the final `agent.message` arrives in Claude Managed Agents?**

Not on its own. If a turn errors or gets interrupted, the buffered `agent.message` might never be delivered, and any preview text you accumulated from `event_delta` events would stay open.

Claude Managed Agents (beta) gives you a second signal, `span.model_request_end`, which marks the end of a model request and still arrives in those failure cases. When you see it, close every preview that its buffered event has not reconciled, because no further deltas are coming for it. A preview thus has two ways to end: the matching `agent.message` replaces it, or `span.model_request_end` closes it.